`initial_events` is an array that seeds a Claude Managed Agents (beta) session when it is created. Passing a single `user.define_outcome` event in it collapses session creation and outcome definition into one round trip, with the same event and the same rules as sending it separately. An outcome is a goal graded against a rubric. The whole create is rejected with a 400 if the array holds more than one `user.define_outcome` or holds one without a `rubric`.